A rate-limit value shown for a Claude API workspace is either the workspace's own stored override or the organization's value, which applies because no override exists. The beta List Workspace Rate Limits endpoint includes the second kind only with `include_inherited=true`, and in that case the item's `value` and `org_limit` are the same number. The field that distinguishes them is `source.type`: `"workspace"` for an override, `"organization"` for an inherited value.